MAIA, the geospatial research engine for places in the United States, names several kinds of question it can answer in its Claude marketplace listing. It can identify which places or properties match a user's criteria, who owns them, what is near them and how many there are in an area. MAIA can also produce a list of those places or properties, with contacts or other details that it researches for each row.